**Fill in the blanks: returning a tool's output to Claude in Python**

The fragment below belongs to a client tool exchange in the Anthropic Python SDK. A client tool is a function that your application runs on Claude's request. Assume `client` is `anthropic.Anthropic()`, `json` is imported, `tools` defines `get_weather` with a required `location` string, and `messages` holds the user question "What's the weather in San Francisco?" Complete the six gaps.

```python
response = client.messages.create(
    model="claude-opus-5-6", max_tokens=1024, tools=tools,
    tool_choice={"type": "auto", "__1__": True},
    messages=messages,
)
tool_use = next(block for block in response.content if block.type == "__2__")
print(tool_use.name, json.dumps(tool_use.__3__))

messages += [
    {"role": "assistant", "content": response.content},
    {"role": "__4__", "content": [
        {"type": "tool_result", "__5__": tool_use.id,
         "content": "15 degrees Celsius, partly cloudy"}]},
]
followup = client.messages.create(
    model="claude-opus-5-6", max_tokens=1024, tools=tools,
    tool_choice={"type": "auto", "__1__": True},
    messages=messages,
)
print(next(block for block in followup.content if block.type == "__6__").text)
```

**Solutions**

1. `disable_parallel_tool_use`. This field lives inside `tool_choice` and requests no more than one tool call per turn, which suits code that extracts one block. It appears on both requests.
2. `tool_use`, the type of the block that carries Claude's call.
3. `input`. The block offers `name`, `input` and `id`. In Anthropic's sample run, `claude-opus-5-6` called `get_weather` with `{"location": "San Francisco, CA"}`.
4. `user`. The result travels in the content list of a user message, positioned after the assistant message that repeats `response.content`.
5. `tool_use_id`. Setting it to the call's `id` ties the result to the call that it answers.
6. `text`, the block that holds the final reply.

Read top to bottom, the finished code is the whole round trip: request with tools, select the call, run the tool, append two messages, request again with the same tools, read the text.